**Q: I'm new to MCP. The Managed Agents MCP server (TypeScript) runs fine locally with Claude Code, so why can't claude.ai in my browser use it, and what changes if I host it?**

Local use relies on the stdio transport, where the client spawns the server as a process. Browser claude.ai can't spawn a local process, so stdio only works with Claude Desktop and Claude Code. The HTTP transport reaches claude.ai, but the URL is then public and the bearer token is the gate in front of everything the server can reach. The server compares the token in constant time, never logs it, and answers a wrong one with a bare 401. The anthropics/claude-quickstarts guide warns not to deploy without TLS and to rotate the token like any API key.